2,700+ domain experts around the world annotate and enhance Thomson Reuters' legal content each day. Their work is one of three things CTO Joel Hron named in July 2026, alongside decades of curated case law and the evaluations the company layers over models like Claude. In his account the model alone is not the reason for trust, and accountability for the end work product stays with the human professional. Those three elements, Hron said, are why a lawyer can rely on an answer from Westlaw.